Preparing a shell for customer-owned storage setup on Google Cloud Storage, under Claude Platform's Enterprise Frontier Safeguards beta, takes two changes: remove the API key from the environment and add an `org:admin` access token. The steps are identical for the `ant` CLI and for the Python, TypeScript, C#, Go, Java, PHP, Ruby and Rust SDKs. The variable to clear is `ANTHROPIC_API_KEY`, and the one that receives the Admin API token is `ANTHROPIC_AUTH_TOKEN`.

```bash
unset ANTHROPIC_API_KEY
export ANTHROPIC_AUTH_TOKEN="<access token with org:admin scope>"
```